Clear and direct wording, specificity, XML tags for structure, and examples are four prompting techniques that each get their own lesson on Claude Academy. A lesson titled Prompt engineering comes before them. Developers who want to work on the prompts they send to Claude will find these lessons under "Prompt engineering techniques" in the course "Building with the Claude API".